Jonas builds a document-search product on Claude Platform on AWS. His company is preparing to offer zero data retention (ZDR) on Covered Models to eligible customers, and he has drafted a ticket to create one API key per workspace.

The workspaces are right, but the keys aren't. On Claude Platform on AWS, and on Claude Models on Google Cloud (Anthropic managed), a platform uses separate workspaces for eligible customers, all other customers and internal usage, and it specifies the workspace on each request instead of creating a key for each one. A team on Microsoft Foundry asks its Anthropic account team how to separate the traffic.

As on any cloud platform, Jonas contacts his Anthropic account team before accepting the Platform Zero Data Retention terms, then waits for them to confirm ZDR is on before moving eligible traffic.